A breakout's `README.md` in Anthropic's agent-sdk-workshop repository guides attendees through that agent scenario. It opens with a one-paragraph description of what the agent does. Next come the scenario (the mock data and setup), how to run it (such as `./workshop breakout my-agent`), and what to tinker with, listing specific things to try. It then gives 3-5 good test prompts that exercise different parts of the scenario. The last part is the edge case to watch, which explains the judgment test and contrasts what a lazy agent does with what a well-prompted one does.